**Direct and Google Play subscriptions in a domain claim**

A Claude Enterprise domain claim, which closes personal accounts on a company's email domain, also ends paid plans. A Pro, Max, or Ultra subscription bought directly from Anthropic is canceled automatically when the user chooses an option or when the deadline passes, and unused time is refunded on a prorated basis. For a Google Play subscription, Anthropic asks Google Play to cancel it and refund the unused time. The user should check Google Play and cancel there if the plan remains active.